A lead at a weather forecasting company wants to know how often her data scientists keep the changes Claude Code proposes, and whether notebook edits fare differently from other edits. So far she has only hallway opinions.

Each record from the Claude Code Analytics API includes a `tool_actions` object for this. It holds four entries: `edit_tool`, `multi_edit_tool`, `write_tool` and `notebook_edit_tool`, matching the Edit, MultiEdit, Write and NotebookEdit tools. Every entry has an `accepted` count and a `rejected` count of proposals that the user approved or turned down.

```json
"tool_actions": {
  "edit_tool": {"accepted": 45, "rejected": 5},
  "multi_edit_tool": {"accepted": 12, "rejected": 2},
  "write_tool": {"accepted": 8, "rejected": 1},
  "notebook_edit_tool": {"accepted": 3, "rejected": 0}
}
```

The values are counts, so she computes rates herself. In this record, Edit acceptance is 45 out of 50 proposals, or 90 percent.